**Decision guide: before writing a Jira integration**

The jira-api skill in the anthropics/claude-tag-plugins repository documents the Jira Cloud REST API. Four questions decide which of its notes apply to a given integration.

**Is the site Cloud or Server/Data Center?** The skill's endpoint reference is written for Cloud, whose platform API is under `/rest/api/3/`. On Server/Data Center, expect `/rest/api/2/` paths and users identified by `name` instead of `accountId`. Credentials there are either username+password over Basic auth or a PAT (personal access token) in an `Authorization: Bearer` header. Descriptions and comments are plain text using wiki markup, not Cloud's ADF format.

**Does the integration need webhooks, and with which credential?** An OAuth2 or Connect app registers dynamic webhooks, which are handled through `GET/POST/DELETE /rest/api/3/webhook`. An integration that signs in with a Basic-auth API token has no access to that endpoint, and the site admin UI is the route for it.

**Will a dynamic webhook be needed for more than 30 days?** If so, the app has to renew it, because these webhooks expire automatically after 30 days. The call that extends the expiry is `PUT /rest/api/3/webhook/refresh`.

**Does it read or write custom fields?** On Cloud, all of them appear under names of the form `customfield_NNNNN`. Fetch the mapping from `/rest/api/3/field` and rely on the field `id`, since it is stable and the display name is not.